Each value under `capabilities.thinking.types` in a Claude model's Models API record carries a `supported` flag. The flag predicts how the Messages API treats a request that uses that value as `thinking.type`, the field that can turn off thinking. When `supported` is `false`, the request comes back as a 400 error. The two values that turn off thinking are `disabled` and `between_tools`, and a model accepts one of them or neither, so read the flags first and send only a value that the model supports.